`subprocess.TimeoutExpired` is caught, not raised, by the unsandboxed bash handler in Anthropic's orchestration mode example (Claude API, Python SDK, `claude-opus-5-6`). `subprocess.run` receives `timeout=BASH_TIMEOUT_SECONDS`, which is 60, and an overrun returns an error result. A second limit, `TOOL_RESULT_MAX_CHARS` (8000), truncates the combined, stripped stdout and stderr so a runaway command can't flood the context window.

```python
except subprocess.TimeoutExpired:
    return f"command timed out after {BASH_TIMEOUT_SECONDS}s", True
output = (proc.stdout + proc.stderr).strip() or "(no output)"
if len(output) > TOOL_RESULT_MAX_CHARS:
    output = (
        output[:TOOL_RESULT_MAX_CHARS]
        + f"\n(truncated at {TOOL_RESULT_MAX_CHARS} chars)"
    )
```